**Who bills me for Claude Models on Google Cloud (Anthropic managed)? And does the spend count toward our commitment?**

The charges arrive on a single Google Cloud invoice, even though Anthropic operates the service. Claude usage through Claude Models on Google Cloud (Anthropic managed) also draws down the customer's existing Google Cloud commitment, which Anthropic calls commitment retirement. One caution applies to customers who already have a discount: Anthropic asks them to contact their Anthropic or Google Cloud account executive before getting started, since discounts cannot be applied retroactively to usage. Anthropic set out these billing terms in its October 22, 2026 announcement.